**Q: I'm looking at the Zoom plugin for Claude and want to call Zoom's transcription service. What base URL should I use, and where's the official spec?**

Zoom AI Services Scribe uses the base URL `https://api.zoom.us/v2`. That value appears in the Scribe API reference bundled with the scribe skill of the Zoom plugin, a partner-built plugin in Anthropic's knowledge-work-plugins GitHub repository. The reference names two canonical sources. One is the OpenAPI JSON at https://developers.zoom.us/api-hub/ai-services/methods/endpoints.json, and the other is the docs overview at https://developers.zoom.us/docs/ai-services/scribe/. Endpoint paths such as `/aiservices/scribe/transcribe` sit under that base URL:

```
POST https://api.zoom.us/v2/aiservices/scribe/transcribe
```